**Getting automatic reconnection when handling Managed Agents custom tools**

A developer who wants reconnection handled automatically in Python, TypeScript, or Go can consider the SDK's tool runners for Claude Managed Agents, a beta feature. The alternative is a simple hand-written loop that switches on `evaluated_permission` whenever `agent.custom_tool_use` arrives, and such a loop has no recovery for a restart or a lost stream. Suppose a person is still approving a call when an interrupt, or a denial from a different client, closes it: the simple loop executes the tool anyway. Confirmation requests for MCP tools and built-in tools also get no answer from it.